**Tools ran, results in hand. Does the follow-up request still need the resumption token I'd been passing along?**

Drop the token, but keep the feature on. In a Claude API conversation that uses Resumable Messages (beta), the request that returns client tool results sets `resumption` without a `token` field:

```json
"resumption": {"type": "enabled"}
```

The results go in a new `user` message, which holds one `tool_result` for each call you actually ran. If you executed four calls collected from across the turn's responses, that message has four `tool_result` blocks. Run the calls and send their results only after a response stops with `stop_reason` set to `tool_use`, and don't run skipped calls.